The `azure`, `gcs`, and `directory` file stores, which hold Files API contents for a self-hosted Claude Managed Agents server, each have their own location keys. For `azure`, `files.store.azure.account` names the storage account and `files.store.azure.container` names a container inside it. For `gcs`, `files.store.gcs.bucket` is the bucket name. For `directory`, `files.store.directory.path` points to a directory that already exists. None of these keys has a default, and both `azure` and `gcs` need `store.backend: postgres`.